A civil engineer has labelled photos of cracks in bridge decks and wants to adapt an existing detector to them. Her laptop is slow, so she may move the run to rented hardware and would like to watch its progress from elsewhere.

The `yolo-training` skill in the Ultralytics YOLO plugin for Claude is for training, fine-tuning or validating Ultralytics YOLO models in Ultralytics Platform, on cloud GPUs or in local code, so either location is in scope. It covers the Python method and the CLI commands:

```python
model.train()
```

```
yolo train
yolo val
```

Remote metric streaming, also covered by the skill, speaks to her wish to follow the run from elsewhere. Among the settings it deals with are `epochs`, `batch`, `imgsz` and devices.